**Q: I've had models garble numbers once the input gets big. Did Triple Whale's engineers say anything about how Claude held up on that in their testing?**

A: They did. Maksim Gorev, AI Engineer at Triple Whale, addressed it in Anthropic's case study, in explaining why the company selected Claude 3.7 Sonnet as its default agent model. He said the agent workflows have to analyze up to 150,000 tokens worth of dashboards and metrics, and added: "Most AI models lose context when processing large volumes of numerical data, but Claude consistently maintains accuracy and provides trustworthy insights. During our evaluations, Claude produced the most reliable results without distorting figures." This is Gorev's account of Triple Whale's own evaluations.